**We're turning on Enterprise Frontier Safeguards, and I assumed "Sealed Safety Data" was just metadata or safety scores. Is it?**

It holds the content itself. In Enterprise Frontier Safeguards (EFS, in beta), Sealed Safety Data is made up of prompts, responses, and model reasoning, all encrypted in Anthropic's format. EFS requires that it go to customer-owned storage, which is a bucket in your own cloud account. Owning the bucket doesn't let your team read Sealed Safety Data, which exists for automated safety monitoring. For a version of a prompt and response that people on your team can read, look to Transcripts, a separate data category.